**Choosing an ongoing job for Claude Tag**

An ongoing job in Claude Tag should be something that a person keeps healthy over time, such as a launch, a stream of decisions, or a resource that people depend on. In the case of a launch, Claude watches the tracker and the channels, works out why something is stuck, finds what is missing, and brings the person the decisions that only they can make.